**Q: So I've been treating stop and resume in openshell-policy like pause and play. The session gets its files back afterward, doesn't it? And what if I hit stop while a sandbox is half built?**

Don't count on the files. In the openshell-policy reference from anthropics/claude-quickstarts, `agentpolicy resume` with the same scope lifts a stop, but a stop replaces a running sandbox's network rules with none. A sandbox left without the base rules is then replaced rather than reused, so the session's own grants (access approved for that session) and its `/workspace` are gone. The half-built case is covered: the dispatcher checks for a stop again just before the Managed Agents worker starts, so a stop recorded while the OpenShell sandbox is being made still keeps its worker from running.